**Four schemes to refuse in a browser driver**

`file:`, `javascript:`, `view-source:` and `data:` are examples of URL schemes that a driver for Claude's beta browser toolset has to refuse itself, because the Python and TypeScript SDKs don't look at schemes. A `file:` URL gives Claude read access to files on the browser host. A `javascript:` URL executes script in the current page even while `javascript_exec` is off. Egress rules, the container's network restrictions, stop neither of these two. Refuse any other scheme you don't mean to open as well. For most drivers, `http` and `https` are enough.